**Lego LLM**

"Lego LLM" is the name of the infrastructure that Skillfully, a recruiting company, built for its AI job simulations. It combines multiple AI models acting in concert to create a seamless simulated experience without additional model training. In Anthropic's case study of the company, CEO Brett Waikart said: "With Claude and Lego LLM, we can create just about anything our employers ask for—it's just like building with Legos."